Deciding halfway through a Claude Managed Agents session that the agent should stop blocking on tool calls, or should start blocking on them again, comes too late for that session. Session updates have no way to enable or disable the behavior. The choice is made once, at creation, through the `async_tools` setting, which is create-only. Settle whether the client needs async tools before sending the create request.